`addListener` registers an app's `IZoomVideoSDKDelegate` subclass, the object that receives SDK events, with the Zoom Video SDK for Windows. It must be called before joining a session. The Zoom plugin's Windows guide registers the delegate first, initializes the SDK second and joins third:

```cpp
sdk->addListener(new MyDelegate());
sdk->initialize(initParams);
sdk->joinSession(context);
```

Here `initParams` is a `ZoomVideoSDKInitParams` and `context` is a `ZoomVideoSDKSessionContext`.